# Two channels of failure in on-demand compaction

A client that uses on-demand compaction on the Claude API (beta header `compact-2026-09-04`) asks Claude to replace a conversation with a signed summary called a `compaction` block. Failure reaches that client by two routes, and a handler has to watch both.

The first route is a response with status 200. A summary appears only when the summarization call ends normally with text and without a tool call. In every other case `content` is empty and `stop_reason` records how the call ended, which is why the client inspects `stop_reason` before touching the block. Two values call for no repair. `"end_turn"` reports a call that produced no text. `"refusal"` reports a declined request, possible because summarization is held to the same safeguards as other requests, and `stop_details` gives the policy category. After either, the application simply continues without a summary.

The second route is an HTTP error, raised by the compaction request or by a later request that carries a block. A 529 `overloaded_error` with `compaction_unavailable` in `error.details.error_code` is transient and deserves a retry. The coded 400s describe a request to correct: `compaction_block_misplaced` when summarized messages precede the block, `compaction_signature_invalid` or `compaction_content_mismatch` when the block was altered, and `compaction_nothing_to_summarize` when `messages` has no `user` or `assistant` content.

Codes accompany only some 400s, and parameter errors offer just a message. Two further 400s concern the state of the conversation. One arises when the final `assistant` turn ends in an unanswered tool call, and sending the tool results clears it. The other occurs on models with preserved thinking: a message that a thinking block is `bound to a different conversation` means the block failed the prefix check, an error to handle in code before compacting.